**The Claude Enterprise MCP tunnel has a "Your own CA" option. I take that to mean our existing corporate CA, so can I just mount that one?**

No. Your company certificate authority (CA) should stay out of the deployment. In this option the CA's private key is deployed alongside the tunnel stack so that the setup component can use it, and that exposes it. On Kubernetes, anyone with read access to the namespace's Secrets can read the key. On Docker Compose, anyone who can read the `data/` directory can do the same. Deploying the corporate CA would therefore give its key to those readers. Create a separate CA that serves this one tunnel and nothing else, working in a new, empty directory, and deploy that CA.